**Allowing Anthropic's outbound IP addresses on GitHub for Claude Code**

Anthropic's outbound IP addresses need to be permitted when a GitHub organization's IP allow list shuts Claude out of a repository and you want Claude Code to start a cloud session on it. The person to ask is an owner of the GitHub organization or enterprise. Once they have allowed the addresses, repeat the command you tried, for example `/autofix-pr`. You know this is the fix you need when Claude Code stops with "Your GitHub organization has an IP allowlist that is blocking Claude".